**Timeline of a Graded Claude Managed Agents Session with a Gated Tool**

This sequence follows one hypothetical Claude Managed Agents session. Its toolset allows everything through `default_config.permission_policy`, while `configs[].permission_policy` sets `always_ask` on `bash`, so that tool waits for approval.

**Start.** The client creates the session with one `user.define_outcome` in `initial_events`, which makes it graded work and starts it in a single call. Sending the event after creation would also start the agent immediately, with no `user.message`. It carries a `description` and the required `rubric`; `max_iterations` is omitted, so 3 applies (20 is the ceiling).

**First tool call.** An `agent.tool_use` event for `read` shows `evaluated_permission` of `allow`. Confirming it would return a 400, since only `ask` events accept confirmation.

**Pause.** A `bash` call arrives marked `ask`, usually with an `evaluation` object naming the policy. Under the server-judged `auto` policy, that object would also hold a `reason_code` such as `indeterminate` or `high_risk`. Next comes `session.status_idle` with `requires_action`, and the pending ids are in `stop_reason.event_ids`.

**Answer.** The client sends one `user.tool_confirmation` per id, with `result:"allow"` here. A `"deny"` could include a `deny_message`.

**First grade.** `span.outcome_evaluation_end` reports `needs_revision`, and a new cycle begins. The client adds guidance with `user.message`, which outcome sessions accept; a `user.interrupt` would mark the current evaluation `interrupted`.

**Second grade.** The result is `satisfied`, and the session goes idle. Two other results also lead to idle: `failed`, for a fundamentally mismatched rubric, and `max_iterations_reached`, after one final unevaluated acknowledgment turn. A client that is not streaming polls `GET /v1/sessions/:id` for `outcome_evaluations[].result`.

**Next task.** Outcomes run one at a time, so the client waits for this terminal event before sending another `user.define_outcome`.